Every time a team at a manufacturing company publishes a new Claude Code plugin catalog on the internal git server or the shared tools drive, the administrator adds another line to his approved list. He wants one rule per location instead.

Two marketplace source types match by pattern in Claude Code's policy lists, `strictKnownMarketplaces` (the allowlist) and `blockedMarketplaces` (the blocklist). A marketplace source says where a `marketplace.json` is fetched from.

* `hostPattern`, with the field `hostPattern`, allows or blocks `github`, `git`, and `url` sources whose host matches.
* `pathPattern`, with the field `pathPattern`, allows or blocks `file` and `directory` sources whose `path` matches.

He uses `hostPattern` for the git server and `pathPattern` for the drive. Neither type registers a marketplace: in `extraKnownMarketplaces` both fail with `Unsupported marketplace source type`, and `claude plugin marketplace add` never produces them.